**What is the Synapse.org thing I saw in the Claude marketplace?**

Synapse.org is a listing among the plugins in the Claude marketplace, found at claude.com/marketplace/plugins/synapse-org. Its own one-line description reads "Search and metadata tools for Synapse scientific data." In practice that covers two jobs: searching Synapse for scientific datasets, and retrieving the metadata that describes them. The data in question comes from collaborative research projects. The listing page carries an "Add to Claude" link, which is how a user adds Synapse.org to Claude.